**Why a moved MCP server may not run on the SSH host in Claude Desktop**

After a managed MCP server is repackaged as a marketplace plugin to run on an SSH host, a Claude Desktop remote session can refuse the plugin's local servers unless two settings are right: `allowedPluginMcpServers` must be unset, and `isLocalDevMcpEnabled` must be `true`. Claude Desktop also has to copy the plugin over, which takes SFTP on the host. Because local Code sessions start the same server on the device, its command has to work on both machines.